Marcus, an IT administrator at a design studio, has been asked by a colleague how Claude actually locates and opens mail once Gmail is linked. He wants the names of the specific operations involved.

The Gmail connector for Claude, listed in the Claude marketplace, exposes its abilities as tools, named operations that Claude can use. Three of them cover finding and reading mail:

- `search_threads`, for searching the mailbox's threads
- `get_thread`, for retrieving a thread
- `get_message`, for retrieving an individual message

A thread is a conversation made of a message and its replies. These tools correspond to what the listing says Claude can do with Gmail connected: search through a user's messages and read entire email threads to give context. Marcus can pass those three names to his colleague.